Claude for Manufacturing is a plugin for Claude that Anthropic announced in the Claude changelog under the heading "Claude for Manufacturing is now available." The entry said that customers on the Team and Enterprise plans could install it. The plugin has 17 skills and four connectors, and the changelog files it under the Operations department and the Plugins feature.